**Platform Coverage Compared in Windsor.ai for Search Ads**

The Windsor.ai for Search Ads plugin for Claude supports Google Ads, Microsoft Ads (Bing Ads) and Yahoo! JAPAN Ads, but its components name different sets of platforms.

| Component | Google Ads | Microsoft Ads | Yahoo! JAPAN Ads |
|---|---|---|---|
| Reporting | Yes | Yes | Yes |
| Platform-specific skill | `google-ads` | `microsoft-ads` | None listed |
| `search-ads-manage` skill | Yes | Yes | Not named |
| `/search-terms` | Yes | Yes | Not named |
| `/wasted-spend` | Yes | Yes | Yes |

**Platform skills.** `google-ads` analyzes and manages Google Ads through Windsor.ai, pulling campaign, ad group or keyword metrics such as cost, impressions and clicks. Its counterpart, `microsoft-ads`, analyzes and manages Microsoft Advertising and retrieves live metrics for campaigns, ad groups, keywords or ads.

**Account edits.** Windsor.ai's listing places changes like adding or removing keywords and negative keywords, or setting budgets, bids and bidding strategies, in Google Ads and Microsoft Ads. The `search-ads-manage` skill names the same two platforms and makes confirmed changes there. It can pause or enable campaigns, ad groups, ads and assets, and it can set budgets, bids, max CPC (cost per click), target CPA (cost per acquisition) and ROAS (return on ad spend).

**Cleanup commands.** `/search-terms` covers Google Ads or Microsoft Ads, where search terms that spend without converting become negative keywords (terms that block an ad from showing) once the user approves. `/wasted-spend` names all three platforms. It flags ad groups that spend with no conversions, or that convert at over twice the account's cost per conversion, and applies fixes after approval.